Most of the iteration on an agent in an Agent SDK workshop breakout (`anthropics/agent-sdk-workshop`, Python) goes into the main agent's instructions, which `config.py` stores as `SYSTEM_PROMPT`. A separate setting covers the moment when someone presses Enter at the prompt: the task that appears then comes from `DEFAULT_TASK`. The defaults for both vary, so the values to start from are the ones in the `config.py` being edited.